**Budget question: how much more is Fable 5.2 than Opus 5.5, and do cache reads go up too?**

Input and output prices double. Claude Fable 5.2 is $8 USD per million input tokens and $40 USD per million output tokens, whereas Claude Opus 5.5 is $4 USD and $20 USD. Prompt cache reads don't rise in this migration: they cost $0.20 USD per million tokens on both Claude Fable 5.2 and Claude Opus 5.5. That cache figure shouldn't be applied to every model, since the price varies; Claude Mythos 5.1, for instance, charges $0.25 USD. Fast mode (`speed: "fast"`) has separate, higher rates.